Before `ai-tool-handoff`, a skill in the corporate-legal plugin of Anthropic's `claude-for-legal` repository, sends work to Luminance or Kira, it tells Claude to try the plugin's native review first:

```
/corporate-legal:tabular-review
```

For anything the user's environment can handle, such as a few hundred documents with a defined column schema, the skill says tabular review is faster to set up, has no per-document cost and keeps the work product local. It reserves handoff for three cases: the corpus is genuinely too large, the team already has a license and workflow, or the matter requires a tool with a validated provenance chain.